A ceramicist has a WordPress site that shows photos of her mugs and bowls, yet visitors cannot buy anything from it. She wants to start selling there, look over the changes before customers do, and then put the new version live.

Those three steps match a set of skills in Build with WordPress, a plugin in the Claude plugin marketplace. Its listing states: "Skills for WooCommerce and Jetpack let you add commerce, preview, and deploy." Adding commerce gives her the shop, previewing lets her look it over, and deploying makes it live.

She does not have to pick the WooCommerce or Jetpack skills by hand. She asks Claude for the WordPress project, and the right skills activate automatically. One of the listing's suggested prompts, "Help me plan a WooCommerce store for my bakery," could be reworded for a pottery studio.